**I'm about to roll out Claude for M365 with one gateway key for the whole company. Does that key stay on a server somewhere, like I assume cloud logins do?**

Neither one sits on a server out of users' reach. When a Claude for M365 deployment signs in to a cloud provider, the credential is obtained on the user's device and used from that device.

A gateway token or API key that you issue centrally works differently: it is distributed to every user's device. Your single company key would therefore be present on each machine running the add-in, so handle it as you would any other shared secret. Keep in mind that the add-in does not encrypt stored credentials, and that a user signing out does not revoke a gateway token or API key.